After years of working with one database, a backend developer has joined a company that keeps its data in BigQuery. His first task is a monthly revenue query. He knows what result he wants, but he is unsure how to write it well in this variant of the language.

The `/write-query` command in the Data plugin for Claude is made for this job. It produces optimized SQL that follows best practices. The plugin's marketplace listing says that it writes SQL for any dialect, a dialect being a particular database's version of SQL, and that it covers SQL best practices across dialects. He invokes the command by its name:

```
/write-query
```

If he also connects BigQuery to the plugin, Claude can explore the schemas and query the warehouse directly.